An IT administrator at a training company is setting up an internal app that runs in Zoom meetings. It reads meeting details, lists who is attending and invites people to open it. He needs to know which permissions to enable.

The zoom-apps-sdk skill in the partner-built Zoom plugin for Claude says that Zoom Apps SDK capabilities, the APIs an app declares it will use, require matching OAuth scopes enabled in Zoom Marketplace. The skill maps eight capabilities to one scope, `zoomapp:inmeeting`. They are `getMeetingContext`, `getUserContext`, `shareApp`, `openUrl`, `sendAppInvitation`, `runRenderingContext`, `authorize` and `getMeetingParticipants`.

His app uses `getMeetingContext` for meeting details, `getMeetingParticipants` for the attendee list and `sendAppInvitation` for invitations. All three are on that list, so he enables `zoomapp:inmeeting` for the app in Marketplace.